**We force the sandbox on through managed settings, and now Claude can't drive the iOS Simulator in the desktop app. Can we have both?**

Yes, with a trade-off. The managed setting `allowMobileSimulatorToolsOutsideSandbox` lets Claude use its tools for the Claude desktop app's iOS Simulator pane even where your managed settings require the sandbox, that is, where `sandbox.enabled` is `true` and `sandbox.allowUnsandboxedCommands` is `false`.

The trade-off is in the key's name: any build or app that Claude starts with these simulator tools runs outside the sandbox. Consider that before enabling it. The key requires Claude Desktop v5.1231.0 or later. Only the desktop app reads it, and the Claude Code terminal CLI ignores it.